**Q: I've been going through the "Retrieval Augmented Generation with Claude" guide in Anthropic's claude-cookbooks repo and I'd like to run the evals. A colleague told me they're built on Promptfoo and have their own README. Is that correct?**

Your colleague is right on both points. The guide's evaluation scripts use Promptfoo, and they sit in the `evaluation/` directory of the guide's folder, `capabilities/retrieval_augmented_generation/`. The folder's top-level README doesn't give the steps itself; it points to `evaluation/README.md` for evaluation instructions. From the root of the anthropics/claude-cookbooks repository, the full path is:

```
capabilities/retrieval_augmented_generation/evaluation/README.md
```

The `evaluation/` directory is separate from `guide.ipynb`, the main tutorial notebook, and from `data/`, which contains the data files for examples and testing.